A contractor maintains one role-inventory script for several client companies that use Claude. For one client it fails with status 400, and her log records only that number, which doesn't tell her which failure occurred.

The script calls List RBAC Roles (`GET /v1/organizations/rbac_roles`), the beta Claude API endpoint that lists role-based access control roles and is available to Claude Enterprise organizations only. Besides the general HTTP errors that any method can return, this endpoint has two error codes of its own:

- `organization_type_not_supported` (HTTP status 400)
- `parent_organization_required` (HTTP status 400)

Since both share status 400, the status alone cannot separate them. The code is the value of `error.details.error_code` in the response body. She changes the script to parse the body, log that field and branch on the two values.